A freelance developer named Aiko uploaded her plugin catalog file and the plugin folders beside it to a web server. Clients can add the catalog in Claude Code by its address, but the plugins, which are listed by relative path, fail.

The cause is how a URL marketplace works in Claude Code. A marketplace added from a source such as the one below downloads only the `marketplace.json` file:

```json
{ "source": "url", "url": "https://plugins.example.com/marketplace.json" }
```

Claude Code doesn't fetch plugin files by relative path from that server, so the folders next to the file are never retrieved. Aiko has two fixes. She can keep the URL marketplace and give each plugin a source other than a relative path, such as an archive URL, which can be on the same host. Or she can keep the relative paths and publish a Git-based marketplace instead.